Priya runs the platform team at a logistics company, and her director wants a chart of how much the company's apps called Claude over the past quarter, one bar per stretch of time. She needs organization-wide numbers rather than logs from each app.

The Claude API beta reference lists an endpoint for this called Get Messages Usage Report. It returns a report of an organization's Messages API usage, aggregated into time buckets, meaning the usage is summed per interval instead of listed call by call. That grouping suits a bar chart.

```
GET /v1/organizations/usage_report/messages
```

The reference marks this endpoint [Legacy], and Priya records that label in her design notes before building on it. Its description covers usage only. Costs in USD come from a separate endpoint, `GET /v1/organizations/cost_report`, which is also marked [Legacy].